A lumber mill's shift-handover summarizer lives on a kubeadm cluster whose tokens name an issuer that nobody outside the mill can reach. The developer is sketching a reverse proxy so Anthropic could look it up. Workload Identity Federation (WIF) on the Claude API offers a way around that proxy: register the federation issuer with `inline` keys, taken from the `keys` array returned by `kubectl get --raw /openid/v1/jwks`.

```json
{
  "name": "onprem-k8s",
  "issuer_url": "https://kubernetes.default.svc.cluster.local",
  "jwks": {
    "type": "inline",
    "keys": [{ "kty": "RSA", "kid": "...", "n": "...", "e": "AQAB" }]
  }
}
```

In this mode Anthropic makes no attempt to connect to `issuer_url`. The value serves purely as a comparison against the JWT's `iss` claim. The trade-off is upkeep: when the cluster rotates its signing key, exchanges fail with a signature error until the developer pushes the new keys.